June 2026 is the cutoff to keep in mind when relying on what Anthropic says about privilege, confidentiality and Claude. The court decisions, bar opinions and product descriptions discussed reflect that date, in a field of law that moves quickly. They are also a vendor's reading of its own products and the public record, expressly not legal advice. These limits apply to the whole of Anthropic's guidance on using Claude for legal work, which encourages anyone making deployment decisions to consult counsel.